The administrator of a real estate listing tool has spending limits on every session, yet large jobs keep finishing above them. His workaround so far is to set each limit lower than he really wants.

His server is self-hosted Claude Managed Agents, and the jobs are dynamic workflow runs (beta): background executions of an agent-written script that starts many agents. When a session reaches its budget, every running agent completes its current model request. Letting fewer agents work at once makes that overrun smaller.

Two settings control this, each with its own scope:

* `workflows.max_live_threads_per_run` applies to each new run.
* `workflows.max_live_threads` applies to all of a session's runs.

He lowers both in the server's settings file and then applies the change.